The code map template in the playground skill of Anthropic's Playground plugin groups the nodes of an architecture diagram by layer, placing each layer in its own horizontal band of Y positions with consistent spacing. Its example puts Client nodes at y 30-80 and Server nodes at y 130-180. Filtering works along two axes: nodes are shown or hidden according to their layer, and connections are shown or hidden according to their type.